**Q: I figured Taplio's Claude plugin has just one upload tool for images and video. Is that all there is?**

There are more than that. The Taplio plugin, which lets you run LinkedIn by talking to Claude, lists five media tools among its 19:

- `attach_media_from_url`
- `create_media_upload_url`
- `upload_media`
- `list_media`
- `pick_media`

From the user's side, Taplio describes media as staying in the chat. Claude opens a panel showing the library you have already built, or a drop zone for a new file, and the media lands straight on the draft. Taplio says Claude can attach your images or video.